**Is the Skill description optional, and how long can it be?**

*I planned to leave `description` blank since the real instructions are in the body of `SKILL.md`. Failing that, I'd paste in a few paragraphs wrapped in XML tags.*

Both plans break the rules for Agent Skills. In the YAML frontmatter of `SKILL.md`, `description` is required and must be non-empty. It is capped at 1,024 characters, and XML tags are not allowed in it.

For content, cover two points: what the Skill does and when to use it.

```yaml
description: Processes Excel files and generates reports. Use when the user asks for a report from a spreadsheet.
```

The description is pre-loaded at startup along with the name, and Claude uses it to choose the right Skill.